A backend developer whose app lets researchers run calculations on uploaded spreadsheets is writing typed models for API responses. She wants to record which environment the code ran in and which skills were loaded there, and needs the right object names.

The Claude Messages API defines two objects for this. `Container` holds information about the container used in the request, and it exists for the code execution tool. `ContainerSkill` describes a skill that was loaded in a container, and it is marked as a response model. So her model for the execution environment corresponds to `Container`, while each loaded skill corresponds to a `ContainerSkill`. The first is about the container itself, and the second is about one skill loaded into it.